**Pull request review: "Add Claude sign-in button to the login page"**

*Change under review:* the login page renders the Claude sign-in button for every visitor. The work supports sign-up from your connector, a Signing in with Claude beta feature that offers **Continue with Claude** in a dialog box when people add the connector in Claude.

**Blocking: the button is visible too early.** In the Claude Console, **Who can link** on the OAuth app's **Settings** tab currently reads **Test users only**. If this ships as written, every visitor sees a button that fails for anyone who isn't a test user. Show it only to test users for now, for example by checking a cookie. Before deploying, confirm that the login page recognizes the tester's browser, and add the test account's email address to the app's **Test users** list.

**Requested: add the login-page check to the test plan.** While logged out of our product, open the connector's test page on claude.ai, click **Test again**, and choose **Use a different login**. Our own login page should load. Clicking the Claude sign-in button there and completing the connection should reach the same account that signing up through the dialog box created.

**Follow-up: remove the gate before the connector review.** The restriction is temporary. Anthropic reviews the connector before turning on the dialog box, and that request is usually made when the app is **Active**, **Who can link** reads **Any Claude user**, and no other review is open, including an earlier connector request. An app in **Testing** gets published for review, and an app limited to our organization gets opened to other people. At that point, show the button to everyone, since people who sign up through the dialog box depend on it to sign in again.